# Test Plan: Failure Paths in a Claude Memory Tool Handler

A handler for the Claude API memory tool (`memory_20250818`) is the application code that executes the file commands Claude requests under `/memories`. This plan exercises its failure replies. The expected strings are the recommended ones. Claude reads whatever text a tool result holds, so a team that chooses other wording should update the assertions.

**Fixture:** `/memories/garden.txt` has three lines, with `tomatoes` on two of them. `/memories/seeds.txt` is another file, and `/memories/beds` is a directory.

| Test | Expected reply |
|---|---|
| `view` `/memories/none.txt` | `The path /memories/none.txt does not exist. Please provide a valid path.` |
| `str_replace` on `/memories/beds` or a missing file | `Error: The path {path} does not exist. Please provide a valid path.` |
| `insert` on `/memories/beds` or a missing file | `Error: The path {path} does not exist` |
| `str_replace` with `old_str` `basil` | ``No replacement was performed, old_str `basil` did not appear verbatim in /memories/garden.txt.`` |
| `str_replace` with `old_str` `tomatoes` | ``No replacement was performed. Multiple occurrences of old_str `tomatoes` in lines: {line_numbers}. Please ensure it is unique`` |
| `insert` into `garden.txt` at line 4 | ``Error: Invalid `insert_line` parameter: 4. It should be within the range of lines of the file: [0, 3]`` |
| `rename` `seeds.txt` onto `garden.txt` | `Error: The destination /memories/garden.txt already exists` |
| `rename` from `/memories/none.txt` | `Error: The path /memories/none.txt does not exist` |

**Extra assertions:**

- After both failed `str_replace` calls on `garden.txt`, the file is unchanged, because a replacement needs exactly one verbatim match.
- After the colliding `rename`, `garden.txt` still holds its original text.
- `insert_line` values 0 and 3 both succeed, since the range includes both ends.
- The `view` message has no `Error:` prefix and covers missing directories as well as missing files.
- Each failure travels in a `tool_result` whose `is_error` is `true` and whose `content` holds the message.